Marisol builds internal tools for a radio station, and the producers want their weekly Zoom panel to look like a studio set instead of the usual arrangement of video tiles. She is looking for a written starting point.

The Zoom plugin, a Claude plugin for planning, building and debugging Zoom integrations, has one. It sits in the `partner-built` folder of Anthropic's `knowledge-work-plugins` repository on GitHub and includes a use-case guide called "Immersive Experiences". The guide covers custom video layouts that replace the standard Zoom gallery view, built with the Zoom Layers API.

Inside the plugin, the file is `skills/general/use-cases/immersive-experiences.md`, so its full path in the repository is `partner-built/zoom-plugin/skills/general/use-cases/immersive-experiences.md`. There Marisol finds layout patterns, an architecture outline, a quick start and performance advice.